A lab head asks her rotation student to work through a structured brainstorming session with Claude. She wants to know what she will have in her hands afterwards, and whether it will be short enough to read before group meeting.

The Intuition Pumps workflow in the scientific-problem-selection skill of Anthropic's Bio-Research plugin tells Claude to finish by producing a 2-page Problem Ideation Document. Page 1, Core Idea, holds the title, the question, the approach, what's novel, why it matters, and the intuition pumps (the skill's systematic idea prompts) that prompted the idea. Page 2, Critical Analysis, covers fixed versus floating parameters, key assumptions with risk levels from 1-5, traps avoided, Plan B and Plan C, literature context with 3-5 key papers, and the first 3 concrete experiments or analyses.